**Task budgets and duplicates within a turn**

A task budget is the advisory token allowance Claude paces against during one agentic turn, which can span several Claude API requests (beta, header `task-budgets-2026-03-13`). Within that turn, a message is charged once however many requests repeat it. Anthropic's audit example transmitted the original user message three times and the first assistant message twice. Each was counted a single time, and the turn used 19,000 of its 100,000 tokens.